**What kinds of documents can I get citations from with the Claude API, and how do I send them?**

The citations feature of the Claude API, which returns the passages that support each claim in Claude's answer, works with three document types: plain text, PDF, and custom content. Custom content is a list of content blocks that you supply yourself.

You have two routes for getting a document into a Messages API request. The first is to put it directly in the message as base64 data, as text, or as a URL. The second is to upload it through the Files API and reference the upload by its `file_id`. Either way, the document goes in a `document` content block, and you turn citations on for it with `"citations": {"enabled": true}`.